A corporate development manager is sizing up a target that runs a slow-growing industrial arm alongside a quickly growing services arm, and one blended forecast seems to describe neither. Anthropic's financial-services repository addresses this case in its dcf-model skill, a guide to discounted cash flow (DCF) valuation. For multi-segment companies, the skill recommends building a separate DCF for each business unit, with different growth rates and margins by segment. The pieces then come together in a sum-of-parts valuation, which adds up the values of the individual units. The skill also says to consider synergies. The manager would give the industrial and services arms their own growth and margin assumptions, value each one, total the results, and weigh any synergies as part of the analysis.